**Making a Claude Enterprise MCP tunnel trust your issuer first**

Deploying a server certificate whose issuer isn't active on a Claude Enterprise MCP tunnel makes requests fail. To avoid that when you use your own certificates, register the issuer first and deploy afterward. Have OpenSSL 3 available, line up an Owner, and prepare `ca.crt` from a certificate authority (CA) that serves only this tunnel and satisfies the CA certificate requirements. With those in hand, you can add the CA to the tunnel.